Revenue leaders who want to bring Claude to an entire sales organization have an Anthropic guide written for that purpose. It walks through setup decisions, lays out a three-phase rollout plan and offers a framework for measuring return on investment. Anthropic released it on September 15, 2026, filed it under Claude Cowork, and titled it "Building an AI-native revenue organization."